Shortening the time from idea to production has long been a goal at Vercel, according to its Chief of Software, Andrew Qu. He observed that people already do most of their creative process in Claude and reasoned that Vercel should meet them where they are. That thinking put Vercel among the first companies to contribute a skill to Claude's directory. The result, released for both Claude Code and Claude Desktop, was the Deploy to Vercel skill.